The message template in escalation-flagger, a skill of the commercial-legal plugin in Anthropic's claude-for-legal repository, starts with three header lines:

```markdown
**Escalating to:** [name]
**Via:** [Slack #channel / email / meeting — per `~/.claude/plugins/config/claude-for-legal/commercial-legal/CLAUDE.md`]
**Urgency:** [deadline if there is one]
```

The body follows with one sentence of deal context and a plain-English paragraph on the issue: what the counterparty wants, why it is outside the team's standard, and what the risk actually is. After that come an exact contract quote, a playbook quote, the options, a brief recommendation, a decision-by date if there is a deadline, and a link to the full review memo.